**Decision guide: does OpenLens fit the question being asked?**

*Who is asking?* OpenLens, available through the Claude plugin marketplace, is built for marketing agencies and for brands doing generative engine optimization (GEO). It measures a brand's appearance in AI-generated answers, so it suits questions about how AI platforms present that brand.

*What is the question?* The marketplace listing for OpenLens claims three capabilities, and each answers a different question:

1. How does the brand stand next to its rivals? OpenLens compares a brand against competitors.
2. Which sources do the AI engines cite? OpenLens shows them, and its tools for Claude include one named `get_citations`.
3. Is the brand's presence changing? OpenLens tracks how that presence shifts over time.

*Which data tools are offered?* Seven OpenLens tools retrieve visibility data. Going by their names, they line up with subjects as follows:

- Mentions: `get_mentions`
- Citations: `get_citations`
- Topics: `get_topic_visibility`
- Prompts: `get_prompt_performance` and `get_prompt_results`
- Attributes: `get_attribute_breakdown`
- Engines: `get_engine_patterns`

A marketing agency interested in the topics where a client brand is visible would look first at `get_topic_visibility`, while one interested in prompts has two tools to consider. The subjects of those queries are managed by a separate set of tools, among them `add_competitors`, `add_topics` and `add_prompts`.